Readers of Lucía's gardening assistant stare at a spinner until the entire answer is ready. She wants words to appear as they are produced, and her Python code still needs the complete message afterward to save in the chat history.

Streaming in the Claude Messages API (`POST /v1/messages`) is switched on with the optional boolean `stream`, which delivers the response incrementally using server-sent events:

```json
{"stream": true}
```

When `stream` is `true`, the SDKs return a raw event stream. Lucía has a better route, because in the TypeScript, Python and Ruby SDKs the recommended way to stream is `messages.stream()`. That method sets `stream` for her and accumulates the events into the final message. With it, her Python app streams the answer and gets the finished message without code of her own to stitch the events together.